Tom added a department number to his fleet's Claude telemetry, and on some laptops every custom label vanished from the collector, not only the new one.

The cause is the app version. In Claude Desktop on third-party (3P), `otlpResourceAttributes` adds attributes to the OpenTelemetry export. In Claude Desktop 20.10192.0 or later, a value can also be a number, `true`, or `false` without quotes:

```json
{"cost.center": 4711}
```

Before Claude Desktop 20.10192.0, one such unquoted value makes the app ignore all of the attributes. Tom can update the older laptops, or quote the value as `"4711"` while versions are mixed.

Some values should stay quoted in any version. Keep the quotes around an ID whose digits must arrive unchanged, such as an ID with leading zeros or one with more than 15 digits.